A text block with nothing in it is rejected by Anthropic's Messages API. This matters for an MCP (Model Context Protocol) client, because a tool result with empty text would convert directly into such a block:

```python
{"type": "text", "text": ""}
```

To keep that from reaching Claude, the client in the Python "Build an MCP client" tutorial, written for MCP Python SDK 2.4.0 or higher, retains only the converted blocks for which `block.get("text") != ""`. The check sits inside its conversion helper, `tool_result_content`.